# Questions and Answers on Why Claude Models Retire

**Why does Anthropic retire Claude models?**
Anthropic currently deprecates and retires models to ensure capacity for new model releases.

**Does Anthropic acknowledge any costs?**
It names three. Users who value a specific model have to migrate to new versions, researchers lose access for ongoing and comparative studies, and retirement introduces risks related to safety and model welfare.

**Are retired models lost?**
Anthropic has committed to preserving model weights for the long term and hopes to make past models publicly available again at some point. A retired model is still unavailable for use, and requests to it fail.

**How do the status labels differ?**
Active means fully supported and recommended. Legacy means updates have ended and deprecation might follow. Deprecated means functional but not recommended, with a replacement named and a retirement date assigned. Retired means no longer available.

**What do dates for active models look like?**
They are tentative and phrased as "not sooner than." On Anthropic-operated platforms such as the Claude API, `claude-fable-5` and `claude-mythos-5` show June 9, 2027. `claude-fable-5-1` and `claude-mythos-5-1` show September 1, 2027, and `claude-fable-5-2` and `claude-mythos-5-2` show November 9, 2027.

**Is a model's status the same everywhere?**
It can differ. Amazon Bedrock (`bedrock-mantle` and `bedrock-runtime`) and Claude Models on Google Cloud (Google managed) are operated by partners, which decide their own retirement schedules.